A paused agent on a self-hosted Claude Managed Agents server changes two things for clients. First, the `status` of the agent's open sessions (`Status` in the C# and Go SDKs) becomes an object instead of a string. Second, requests for new sessions, messages, and tool confirmations return a `400` error. Both effects hold while the agent is paused, so check code that sends events or monitors sessions.